A release engineer at a manufacturing firm keeps the archives of the plugins that her team submits to the shared collection in their Claude organization. Two builds have nearly identical names, and she wants to know which one was submitted and published.

A fingerprint in the Compliance API activity feed can help. In `GET /v1/compliance/activities`, an `org_library_submission_resolved` activity records a decision on a submission to the organization library, or the completed publication of an accepted one. Its `content_hash` is the SHA-256 digest, in hex, of the submitted version's archive as submitted. She can compare that value with the digests of her own archives. The field is a digest of the content and never the content itself, so it cannot restore a lost file. It is set only on a record whose `publish_completed` is true, and it may be empty even there.